Reviewing a week of successful security sensor installs, IT administrator Felix spots one laptop whose record differs from the rest in a single true-or-false field. The laptop runs a released build of Claude Desktop, and he is inclined to count it as fine because the record says the install completed.

The field is `test_hooks_latched`, an attribute on both of Claude Desktop's EDR (endpoint detection and response) install events, which report the sensor install in Claude's virtual machine to an OpenTelemetry collector. It should be `false`. If it is `true` on a `lam_vm_edr_extension_install_completed` event from a released build, that install should be treated as unconfirmed.

Felix takes the laptop out of his success count and checks how the app was started on it. He also adds a collector query that flags completed events where the attribute is `true`.